**What's `ce-project-tags-2026-10-09`? A teammate's script that labels our claude.ai projects has that string in it, and I don't want to delete something important.**

Keep it. That string is the beta header for the project tag endpoints on Claude Platform, which are the calls your teammate's script uses to work with tags on claude.ai projects. The feature has beta status, and `ce-project-tags-2026-10-09` is the header value that goes with it.

The endpoints identify each project by its claude.ai project ID, and requests use an Admin API key. So besides the header value, expect the script to hold a list of project IDs, or a step that looks them up, and a key for the Claude organization that owns the projects.